Webhook signature verification is marked critical in the Zoom plugin's Team Chat webhook guide, which states: "Always verify webhook signatures to prevent unauthorized requests." The guide's reasoning is that an endpoint without verification will accept fake webhooks from anyone. Such forged requests could potentially trigger unauthorized actions, cause denial-of-service attacks or give access to sensitive data.